**`auth.mcp_oauth.refresh`**

The `refresh` block is an optional part of `auth.mcp_oauth` in the Anthropic Terraform provider's `anthropic_beta_vault_credential` resource. It holds the refresh token configuration for an OAuth credential that supports token refresh. The block cannot be added or removed in place: configuring it on an existing credential, or taking it away, destroys and re-creates the resource.

```terraform
mcp_oauth = {
  refresh = {
    client_id        = "example_client_id"
    refresh_token_wo = "example_refresh_token"
    token_endpoint   = "https://auth.example.com/token"
    token_endpoint_auth = {
      client_secret_basic = {
        client_secret_wo = "example_client_secret"
      }
    }
  }
}
```